For a capacity review, a grocery-delivery company wants a chart showing each Claude workspace's cap as a fraction of the company ceiling. The analyst assumes two calls and a join are required. Claude Platform's Rate Limits API already pairs the numbers. In the default response of `/v1/organizations/workspaces/{workspace_id}/rate_limits`, every limiter present has `type`, `value`, `org_limit` and `source`:

```json
{
  "type": "requests_per_minute",
  "value": 1000,
  "org_limit": 4000,
  "source": { "type": "workspace" }
}
```

`value` is the workspace's override and `org_limit` is the organization-level value for the same limiter, so this example charts as one quarter. The division needs a guard: `org_limit` is `null` when the organization has no configured limit for that limiter type. Because the default response holds overrides only, `source` there is always `{"type": "workspace"}`.